Picture a developer who copies `claude-haiku-5-5` from the list of Claude models offered in Microsoft Foundry and sends a request before creating a deployment of Claude Haiku 5.5. The spelling is right, but the model has not been deployed. A colleague might hit the same wall because the model or deployment isn't available in their Azure region. Either situation, like a wrong deployment name, can produce `Model not found` or `Deployment not found`.